**Q: First time launching Claude Code with my dev channel and I'm getting a string of prompts. What are they and what do I pick?**

When you run `claude --dangerously-load-development-channels server:webhook` (needed for custom channels during the research preview), up to three dialogs appear before the session opens, in this order:

1. **Folder trust** shows up if you haven't trusted this folder or one above it. Choose the option that starts with **Yes**.
2. **Project server consent** appears on the first session after you add the server to a project-level `.mcp.json`. It reports "New MCP server found in this project: webhook". Choose **Use this MCP server**.
3. **Development channels warning** lists the development channels being loaded. Choose **I am using this for local development** to go on, or **Exit** to quit.

Claude Code then spawns your channel server as a subprocess.